A curriculum-planning app for teachers generates semester outlines on Claude Opus 4.6 (`claude-opus-4-6`). Its developer wants another model to look over the approach while the outline is being written, and picks Claude Sonnet 4.6 because it shares the version number. The request fails with a `400 invalid_request_error`.

She is using the advisor tool, a beta Claude API feature in which the executor model consults an advisor model for strategic guidance. An Opus 4.6 executor does not accept Sonnet 4.6. Sixteen other models qualify:

- Claude Mythos 5.2, 5.1 and 5
- Claude Fable 5.2, 5.1 and 5
- Claude Opus 5.6, 5.5, 5, 4.8, 4.7 and 4.6
- Claude Sonnet 5.6, 5.5 and 5
- Claude Haiku 5.5

She sets the `model` inside the `advisor_20260301` tool definition to one of them, such as `claude-sonnet-5-6`, and keeps `claude-opus-4-6` at the top level.